# Worked Example: An Office Visit Under the procedure-coding Skill

This example applies the rules of procedure-coding, a skill in Anthropic's `anthropics/healthcare` repository that assigns CPT and HCPCS Level II codes from an encounter note.

**The note.** A patient comes to the office for ongoing management of a single serious chronic condition. Blood is drawn, a CBC and a BMP are ordered and their results appear in the note, and an ECG is performed during the visit. The vitals list a BMI, and the social history records tobacco status.

**The visit.** The skill permits one evaluation and management (E/M) code per encounter unless a separately identifiable service is documented, so the visit yields a single office E/M code. Since the visit manages one serious or complex chronic condition over time, the complexity add-on may apply next to it.

**The ancillary services.** The blood draw is billable on its own as a venipuncture, whichever lab it serves. The ECG also gets its own code, as a pulse-ox performed in the visit would.

**The labs.** Each ordered test with a result in the note is coded. CBC and BMP are panels, and the skill bills a panel (CMP is another) under its panel code instead of its components, which gives two lab codes here.

**The BMI and tobacco status.** Neither produces a code. The skill instructs Claude not to output quality-reporting G-codes in the G8-/G9- range or non-covered-item codes, because their place on a claim turns on the practice's program enrollment and the payer. A data point that merely shows up in the note does not by itself justify the matching quality code.